**I saw `-d` in a curl call for the Claude cost report and figured it's a POST with a body. Do I need to send JSON with start date, end date, limit and so on?**

No, it's a GET with query parameters. The call to the legacy `GET /v1/organizations/cost_report` endpoint pairs `-d` with curl's `-G` flag, which passes `starting_at` in the query string:

```bash
curl -G https://api.anthropic.com/v1/organizations/cost_report \
    -H 'anthropic-version: 2026-10-21' \
    -H "Authorization: Bearer $ANTHROPIC_API_KEY" \
    -d 'starting_at=2024-10-30T23:58:27.427722Z'
```

`starting_at` is an RFC 3339 timestamp, and it's the only parameter this example sends because it's the only one not marked optional. `ending_at`, `limit`, `bucket_width`, `group_by[]` and `page` can all be left off. For new work, Anthropic points to `GET /v1/organizations/analytics/cost` instead.